Grace, a research assistant, can start an example server from her terminal, but Claude shows no sign of knowing about it. She needs to tell Claude how to find and launch it.

To use a Model Context Protocol (MCP) server with Claude, she adds it to her configuration as a named entry under the `mcpServers` JSON key. Each entry has a `command` such as `"npx"`, an `args` array and, where needed, an `env` object of environment variables:

```json
{
  "mcpServers": {
    "memory": {
      "command": "npx",
      "args": ["-y", "@modelcontextprotocol/server-memory@2.2.2"],
      "env": {
        "MEMORY_FILE_PATH": "/path/to/memory.jsonl"
      }
    }
  }
}
```

More servers go in as further named entries. The version in `args` should stay exact and be updated when a security fix is released; the pin does not cover dependencies.